"Available" and "research preview" are the two statuses that fast mode can have on Claude Platform. Fast mode runs a model with a faster inference configuration, and five models support it. Claude Fable 5.2, Claude Mythos 5.2, Claude Opus 5.6 and Claude Opus 5.5 are available wherever a platform lists them. Claude Opus 5 is in research preview. A status says nothing about reach: each of the five is missing from the fast mode list of at least one platform.